**Q: Slightly nervous here. If I import the local sessions from my earlier Claude Desktop install, do they vanish from where they were?**

They stay put. The import wizard in Claude Desktop on third-party (3P) copies local sessions and doesn't move them, so your original history remains where it is.

This applies to step 2 of the wizard, which handles tasks and Code sessions on your machine, whether the wizard found them from an earlier install or in a folder you added, such as a backup. The copies go into the local session store when you click **Import** on the **Review** step.